**Two Slack addresses in one credential (Managed Agents, Ruby SDK)**

`"https://mcp.slack.com/mcp"` and `"https://slack.com/api/oauth.v2.access"` both appear when a Slack OAuth credential of type `mcp_oauth` is saved to a vault in Claude Managed Agents (beta), and they are not interchangeable. The first address is Slack's MCP server, so Ruby code writes it at the top level of the `auth` hash as `mcp_server_url`. The second is the OAuth token endpoint, so it goes one level down, inside the `refresh` hash, as `token_endpoint`. The complete `auth` hash is an argument of `client.beta.vaults.credentials.create`.